The MCP Scientific Computing Interest Group leaves authorization and identity mechanics out of its scope. OAuth flows, scopes and token handling in the Model Context Protocol (MCP) belong to a different community group, the Authorization IG (interest group). The Scientific Computing group keeps to topics such as quantities and units, reproducibility, numerical datasets and long-running computation.